Project membership decides whether Claude Code work done on cloud infrastructure can be retrieved through the Compliance API. If the session belongs to a project in the new projects experience, where session coverage is in beta, it can be returned. Outside such a project, neither the local nor the remote session endpoints return it. The sessions under this rule are Claude Code cloud sessions, including Claude Code cloud scheduled tasks.